**Don't feed the granted scope back into a refresh**

Code that saves the scope from a token response and resends it when refreshing will fail on a customer billing connection in Claude Platform OAuth (beta). A refresh for a `billing:attribution` connection must carry no `scope` parameter at all. The saved value wouldn't resemble the original request anyway. An app that asked for `billing:attribution offline_access` reads back something different from both grants:

```json
{ "scope": "workspace:inference" }
```

That value, `workspace:inference`, is what the response field always holds for these connections.